# Migration ticket: clear data retention before Claude Opus 5.6 traffic moves

**Goal.** Confirm that each environment meets the 30-day data retention requirement of Claude Opus 5.6, or qualifies for its zero data retention (ZDR) exception, ahead of the model change.

**Task 1: record the organization's arrangement.**
- Standard data retention: close the task, as no change is needed.
- Enterprise Frontier Safeguards ZDR: close the task, as this arrangement permits Claude Opus 5.6.
- Legacy ZDR (every other ZDR arrangement): find out whether the model can be used under it. Eligibility isn't universal, and approval or acceptance of terms may come first, so traffic stays where it is until this is settled.

**Task 2: only if Legacy ZDR doesn't cover the model.** Choose a workspace, enable 30-day retention on it, and route Claude Opus 5.6 calls through it. List what else runs in that workspace beforehand, because the setting reaches all of it. A workload that needs Legacy ZDR belongs in a separate workspace, on a model with no retention requirement.

**Task 3: cloud deployments.** The requirement holds there too, and retention might have to be switched on.
- Claude Models on Google Cloud (Google managed): turn on data sharing. Until then requests return 403, except in projects approved to use the model with ZDR.
- Amazon Bedrock: look up whether the account already has retention on for some other model, since that can also apply to Claude Opus 5.6. Review the Amazon Bedrock data retention rules, including who may use the model in AWS GovCloud (US).

**Done when** each task has a recorded outcome and an owner.